An active, confirmed case of diabetes mellitus is the example diagnosis in the `fhir-developer` skill, which belongs to Anthropic's Claude for Healthcare plugin. The disease is coded with SNOMED CT:

```json
"code": {"coding": [{"system": "http://snomed.info/sct", "code": "73211009", "display": "Diabetes mellitus"}]}
```

The value `active` goes in `clinicalStatus` with the system `http://terminology.hl7.org/CodeSystem/condition-clinical`, and `confirmed` goes in `verificationStatus` with the system `http://terminology.hl7.org/CodeSystem/condition-ver-status`. All three coded elements are part of the skill's sample FHIR R4 Condition resource.